**`get_stock_price`: a sample client tool definition**

`get_stock_price` is an example of a client tool, meaning a tool that your own code executes, written for the Claude API's `tools` parameter. The definition gives a name, a description, and an `input_schema` of type `object` with one required string property, `ticker`:

```json
{
  "name": "get_stock_price",
  "description": "Get the current stock price for a given ticker symbol.",
  "input_schema": {
    "type": "object",
    "properties": {
      "ticker": {
        "type": "string",
        "description": "The stock ticker symbol, e.g. AAPL for Apple Inc."
      }
    },
    "required": ["ticker"]
  }
}
```

An object of this form can be placed in the `tools` array of a request to the beta `POST /v1/messages/count_tokens` endpoint.